**Q: One of my custom tools is very slow. As I understand it, the final output has to be in the very next message to Claude, so everything waits on it. Any way around that?**

Yes, through async tools, an optional Claude API feature meant for slow custom tools. With async tools, you still include a `tool_result` block for the slow call in the next user message, but that block can carry `status: "running"`. The tool's actual output follows in later messages.

So the rule for parallel tool calls still applies: each `tool_use` block from Claude's turn gets one `tool_result` in the next user message, matched by `tool_use_id`. Async tools change what the slow call's block can say at that point, which is that the work is still running.